Hana wrote an agent and never configured any permission rules for it, yet it follows the same rules and hooks she set up months ago for Claude Code in her terminal. She suspects a bug.

This is the Claude Agent SDK's default behavior. Permission rules, hooks and other Claude Code configuration live in settings files such as `.claude/settings.json`. An agent started with default options reads the user, project and local settings files, exactly the ones the Claude Code CLI reads. Her earlier setup carries over with no extra code.

If Hana wants that shared configuration, she leaves the options as they are. If she doesn't, she names the sources to keep in `settingSources` (TypeScript) or `setting_sources` (Python), and the agent loads only those among the three.